A game studio is reorganizing its build automation. Mei wants the nightly build's Anthropic tokens to belong to a different service account, wants to tweak one condition on which jobs qualify, and wonders whether she can switch identity providers in the same edit.

All three questions concern a federation rule, which binds an external OIDC identity to Anthropic. Mei edits it with the Claude API's Update Federation Rule endpoint, `POST /v1/organizations/federation_rules/{federation_rule_id}`, using an `org:admin` OAuth token.

The provider can't change, since `issuer_id` is immutable. The `target` is replaced as a whole object when set, and it is currently always a `service_account` target. The `match` object is also replaced whole, so she sends every matcher field she wants to keep, not only the one she is adjusting. All populated matcher fields must pass for the rule to match.